**The Motion (beta) template for Claude artifacts**

Motion is a beta artifact template in Claude that makes animated explainers, charts, and walkthroughs from a user's content and exports them as MP4 video. It is available on Team and Enterprise plans only. The default differs by plan: Motion is on for Team and off for Enterprise. Admins change it under Templates in Organization settings > Artifacts.